Server-side refusal fallback in the Claude API, a beta feature enabled through the `fallbacks` parameter, does not guarantee an answer. The fallback model that re-runs a declined request is able to refuse as well, so an application still needs a path for the case where the entire chain declines. That outcome is visible on the final response, whose `stop_reason` field then holds the value `"refusal"`.